Claude turns a research paper into presentation materials in Claude.ai through a request with two parts. First, the user describes the presentation context, which can include the time limit, who will be in the audience and how many people are presenting. Second, the user asks Claude to extract the key findings and create structured presentation materials from the paper and any supporting data. The user supplies the research expertise, while Claude extracts themes, restructures the content and handles formatting details.